**Will changing runtimes mean redesigning the integration?**

Amara prototyped a travel-booking agent whose model-written scripts run in Deno, and she may move to Wasmtime later. Her prototype lets scripts open network connections to reach Model Context Protocol (MCP) servers, and she fears that a different runtime will demand a new design.

In MCP programmatic tool calling (code mode), the integration pattern stays the same whichever sandbox runs the code, and it has three steps:

1. The host injects function stubs, which are generated functions that stand in for MCP tools, into the sandbox.
2. The host intercepts calls to those stubs over an in-process or stdio channel.
3. The host dispatches each call as a `tools/call` request to the MCP server.

Because the channel is in-process or stdio, network permissions can stay fully denied. Amara can remove the scripts' network access now and keep these three steps if she switches runtimes.